**Q: Newbie question: what does prompt caching do in the Claude API, and why are there two durations?**

Prompt caching reuses a cached prompt prefix, meaning the opening portion of a prompt, from a recent request. That reduces both processing time and cost.

The durations describe how long the cached content lives. Five minutes is the default, and every use of the cached content refreshes that lifetime at no extra cost. Steady traffic with short gaps can keep it alive that way. The 1-hour lifetime is the alternative, and it has a higher cache write price than the 5-minute default. Consider it when your requests are spaced more than five minutes apart.